# Launch checklist for a product feature built on Claude's computer use tool

Run through these items before end users can turn on a feature in which Claude drives a desktop with `computer_toolset_20260801`. Computer use carries risks that standard API features do not have, and access to the internet raises them.

**Integration**

- [ ] The team has considered the recommended starting points: a partner's integration, or the computer toolset class in the Python and TypeScript SDKs. That class targets `computer_toolset_20260801` and is in beta. Handling the tool calls by hand is the alternative.

**Environment**

- [ ] The desktop runs in a dedicated virtual machine or container with minimal privileges, which guards against direct system attacks and accidents.
- [ ] Sensitive data, account login information for example, is kept away from the model to prevent information theft.
- [ ] Internet access is restricted to an allowlist of domains, which lowers exposure to malicious content.

**Human confirmation**

- [ ] Decisions that might have meaningful real-world consequences pause for a person's approval.
- [ ] Tasks that need affirmative consent pause as well. Accepting cookies, completing a financial transaction and agreeing to terms of service all belong in this group.

**Data location**

- [ ] The team knows where screenshots and files end up. Computer use is a client-side tool, so they are captured and stored in your environment, not by Anthropic.
- [ ] Anyone describing the feature's retention status states it with its exception: the tool is eligible for zero data retention (ZDR), and restrictions apply to Covered Models.

**End users**

- [ ] The product explains the relevant risks of computer use to end users.
- [ ] The product obtains their consent first and enables computer use only afterward.